**I assumed that listing service account members with the Claude API shows every membership, including the default workspace one. Is that wrong?**

It is wrong on that point. The beta List Service Account Workspace Members endpoint (`GET /v1/organizations/workspaces/{workspace_id}/service_accounts`) does not include the implicit default-workspace membership in its list. If your script expects that membership to appear in `data`, it will not find it there.

A second exclusion applies as well: memberships of archived service accounts are omitted. Treat the response as the workspace's service account members minus those two cases. Calling the endpoint takes an OAuth access token with the `org:admin` scope, not an Admin API key.